**Q: Does Anthropic show a full, realistic slash command that asks the user questions, and what tools does it need?**

Yes. The command-development skill in Anthropic's plugin-dev plugin, found in the GitHub repository anthropics/claude-plugins-official, presents one as its real-world example of an interactive Claude Code slash command. The example is the "Launch multi-agent swarm" command from the multi-agent-swarm plugin. Its YAML frontmatter, the configuration block at the top of the command's Markdown file, is two lines:

```markdown
---
description: Launch multi-agent swarm
allowed-tools: AskUserQuestion, Read, Write, Bash
---
```

Four tools are allowed: AskUserQuestion, which presents multiple-choice questions to the user while the command runs, along with Read, Write and Bash.